**Updating to unblock code output without losing a check**

One way to stop a hook from withholding the output of Claude's JavaScript is to update Claude Code. This concerns experimental Code Mode, where that JavaScript makes the tool calls. The update also ends the inspection of code output that a `UserPromptSubmit` hook was doing, because the output no longer reaches it. Anyone who depends on that inspection should put it in a `PostToolUse` hook before updating. The version where the change takes effect is v2.1.328, and later versions behave the same way.